**Q: I've been using exit codes in my Claude Code hooks for a while, and they feel limiting. Is there something richer, and can I combine it with exit 2?**

Exit codes give a hook two options: block or stay silent. For finer control, exit 0 and print a JSON object to stdout. A `PreToolUse` hook, for example, can use JSON to deny a tool call with a reason or to escalate it to the user for approval.

Pick one approach per hook rather than combining them:

- To block with a message, write it to stderr and exit 2.
- For structured control, print JSON to stdout and exit 0.